**Q: We sell eggs by the dozen. Can the schema make Claude's `quantity` a positive multiple of 12?**

The schema can make it an integer, but not enforce the arithmetic. Claude structured outputs (JSON outputs via `output_config.format`, and strict tools via `strict: true`) accept the types object, array, string, integer, number, boolean and null. The numerical constraints `minimum`, `maximum` and `multipleOf` are not supported, and neither are complex array constraints.

Declare `"quantity": {"type": "integer"}` and check the rule in your own code. If only a handful of order sizes exist, `enum` is supported and can list them. With a Pydantic model in the Python SDK or a Zod schema in the TypeScript SDK, unsupported constraints are removed before sending and validated client-side.